Before a Monday pipeline call, Tomás, an account executive selling to health systems, has three questions. Who is involved in the purchase at each account? What has changed there lately? What should he do next? He would like the answers without switching away from where he is working. Connecting Revealed, a healthcare sales intelligence product, to Claude covers all three. With the connection in place, he can pull his buying-group map, which answers the first question. He can pull the latest change signals on his target accounts and on the people in them, which answers the second. For the third, he can pull ranked next-best-action recommendations. Revealed's Claude marketplace listing says that users get all of this without leaving their workspace. The connection requires a Revealed account.